Fixing suppressed or inactive listings, diagnosing a drop in Amazon sales and checking FBA inventory for stockout risk are three seller tasks that each have a slash command in Claude. The matching commands are `/sp-fix-listing`, `/sp-sales-drop` and `/sp-stockout-check`. All three come with Amazon Selling Partner, the beta plugin on the Claude marketplace that links a Seller Central account to Claude.